`tools/list` is the Model Context Protocol (MCP) method that a client sends to ask a server for the list of tools it has. In the 2026-07-28 schema, the request message for this method is typed as `ListToolsRequest`. The message travels from client to server as a JSON-RPC request, so it expects a response. On success, the reply carries `Tool` objects, each a definition of a tool that the client can call.